**Listing content types before writing prompts**

Comedy, Reviews, Storytelling, Personal vlog, Educational and Entertainment are six genres that a video script generator built on Claude might have to cover. Writing down such a list, which names each type of content the application could be asked to handle, is where the design work starts. The types become the categories into which user input is later sorted before it goes to a specialized pipeline. Defining them is the first step in setting up a routing workflow.